An administrator who wants a Claude Code hook, meaning a handler that fires automatically at a lifecycle event, to apply organization-wide puts it in managed policy settings. To ship a hook together with a plugin so that it works whenever the plugin is enabled, place it in the plugin's `hooks/hooks.json`. A hook that should exist only while a particular subagent runs belongs in that subagent's frontmatter, and a hook that should travel with a skill goes in the skill's frontmatter. All four options can be shared with other people.